**Decision guide: which Salesforce REST endpoint answers the question?**

The choices below draw on the Salesforce REST API reference bundled with the salesforce plugin in Anthropic's claude-tag-plugins repository. Short paths such as `/limits` sit under `/services/data/vXX.0/`, where `vXX.0` is an API version. SOQL is the query language that the query endpoints run.

**If the supported API versions are unknown,** call `GET /services/data/`. This path has no version segment, and it returns every version that the org supports.

**If the doubt is about authentication,** request `GET /services/data/vXX.0/`. It lists that version's resources and makes a good sanity check.

**If the question is how much allowance is left,** use `GET /limits`. Entries such as `DailyApiRequests`, `DataStorageMB` and `DailyBulkApiBatches` each report `Max` and `Remaining`.

**If a rough size is enough,** `GET /limits/recordCount` supplies approximate record counts for the objects whose API names are passed, comma-separated, in `sObjects`.

**If the records themselves are needed,** put the SOQL in the `q` parameter of `GET /query`. The reply is `{totalSize, done, records[], nextRecordsUrl?}`, and `Sforce-Query-Options: batchSize=N` is the header that tunes page size within 200–2000.

**If more pages remain,** there are two routes. One is `GET /query/{queryLocator}`. The other is a plain `GET` on `nextRecordsUrl` exactly as returned, since it is already a full path.

**If deleted or archived data must be included,** switch to `GET /queryAll`. It behaves like `GET /query` but adds archived records and soft-deleted ones, meaning those with `IsDeleted=true`.

**If a query is slow or its selectivity is in question,** send `GET /query?explain=<soql>`. The result is the query plan, which covers index usage, cost and cardinality.